# Code review: client configuration in the Anthropic Python SDK

A pull request adds this shared Claude API client:

```python
from anthropic import Anthropic

client = Anthropic(
    max_retries=0,
    timeout=20.0,
    default_headers={"anthropic-version": "My-Custom-Value"},
)
```

**On `default_headers`.** Please remove this unless there is a specific need. The SDK already sends `anthropic-version` automatically, using the API version that belongs to the SDK's major version. Overriding default headers might lead to incorrect types and other unexpected or undefined behavior in the SDK. If only one call needs another value, pass `extra_headers={"anthropic-version": "My-Custom-Value"}` on that request, which carries the same risk but affects a single call.

**On `max_retries=0`.** Zero turns retries off for every request, whereas the default is 2. Where one call needs its own count, `with_options(max_retries=...)` sets it per request.

**On `timeout=20.0`.** The float is in seconds, so all requests get a 20-second default. That is valid. For more granular control the option also accepts an object such as `httpx2.Timeout(60.0, read=5.0, write=10.0, connect=2.0)`, after `import httpx2`. Note a side effect: the SDK normally raises `ValueError` for a non-streaming request expected to run beyond roughly 10 minutes, and overriding `timeout` at client or request level disables that check, as `stream=True` does.

**Suggested revision:**

```python
client = Anthropic()

client.with_options(max_retries=5).messages.create(
    max_tokens=1024,
    messages=[{"role": "user", "content": "Hello, Claude"}],
    model="claude-opus-5-6",
)

client.with_options(timeout=5.0).messages.create(
    max_tokens=1024,
    messages=[{"role": "user", "content": "Hello, Claude"}],
    model="claude-opus-5-6",
)
```

This version keeps the client defaults and applies each exception to the call that needs it.